A former journalist joining a research team opens a paragraph with a vague compliment about sales and is told it does not read like the firm's reports. The writing-style rules in the quality checklist of the initiating-coverage skill, part of the equity-research plugin in Anthropic's anthropics/financial-services repository, show what an initiation report should sound like. The first rule is to lead with numbers, and the checklist's own example is "Revenue grew 15% to $1.2B" rather than "Strong revenue". The remaining rules are to use "vs." rather than "versus", to be direct and concise, to keep a professional institutional tone throughout, and to use no informal language. Her fix is to put the figure at the start of the sentence, then check the draft for "versus" and casual phrasing.